**Passing AWS credentials to Claude Code for one shell session**

When credentials for Amazon Bedrock should exist only in the shell you are working in, Claude Code can pick them up from exported variables. How many you set depends on the kind of credential. Temporary credentials come with a session token and take all three lines below. An IAM user's key takes just the first two, though AWS advises against such keys when real data or purpose-built software is involved. PowerShell uses this form, and Bash or Zsh use `export` with the same names:

```powershell
$env:AWS_ACCESS_KEY_ID = "your-access-key-id"
$env:AWS_SECRET_ACCESS_KEY = "your-secret-access-key"
$env:AWS_SESSION_TOKEN = "your-session-token"
```